**Question:** What does an MCP client actually do?

**Answer:** In the Model Context Protocol (MCP), the client is the piece that allows your application to communicate with an MCP server and access what the server offers. It works as a bridge between your application code and the server. Your code asks the client for something, such as the list of available tools or the execution of one particular tool, and the client talks to the server on its behalf. Because the client sits in that position, the rest of your application can use the server's functionality without dealing directly with the low-level connection details.